# XMemo: A Shared Memory Plugin for Claude

XMemo is a plugin in the Claude marketplace. Its listing calls it "the Memory OS for AI agents" and describes its purpose as giving Claude a memory that belongs to the user and that Claude shares with the user's other AI tools. According to the listing, this lets a person switch from one AI to another and keep their projects, decisions, preferences, and progress.

The plugin bundles three kinds of components.

**A connector.** The connector is named Xmemo, and it connects to xmemo.dev.

**Skills.** Each skill is a named procedure for a particular kind of task. XMemo includes six: audit-progress, brainstorm, checkpoint, distill-session, get-started, and handoff-work.

**Hooks.** A hook is tied to a named event. The XMemo plugin has seven of them:

| Hook | Timing given in the listing |
|---|---|
| PostToolBatch | No description given |
| PreCompact | Runs before a conversation is compacted |
| SessionEnd | Runs when a session ends |
| SessionStart | Runs when a session starts |
| Stop | Runs when Claude finishes responding |
| StopFailure | No description given |
| TaskCompleted | No description given |

Two of the hooks, SessionStart and SessionEnd, mark the two ends of a session. Stop is tied to the end of Claude's response rather than the end of the session, and PreCompact runs ahead of compaction.